A security lead at an engineering consultancy reviews logs each Monday and learns about mishandled design files days after the fact. She wants protection that acts on the laptop at the moment a person, or an AI agent working for that person, tries to misuse the data.

Among the Claude Compliance API integrations, Bold Security addresses this. It prevents sensitive data from being misused by users or AI agents, with real-time protection directly on the endpoint. The Compliance API is what lets security platforms monitor Claude activity, and it is available to Claude Enterprise plans and Claude Platform customers.

If her firm is on Claude Enterprise, its Primary Owner enables the API from Organization settings > API, an access key is created, and the Bold Security setup guide handles the rest. Claude Platform customers contact their Anthropic sales team.